**Which GKE versions serve which Agent Sandbox API**

Three GKE versions matter to operators of self-hosted Claude Managed Agents sandboxes installed with the `cma-sandboxes` Helm chart. On 1.35, `v1alpha1` is the sole Agent Sandbox API version served. Starting at 1.36.3-gke.1767000, two versions are available side by side. At 1.37.2-gke.1325000, `v1alpha1` is removed. The command below prints the versions a cluster currently serves. Each Helm release on the cluster has to be moved, ahead of that removal, to `v1beta1`.

```sh
kubectl api-versions | grep agents.x-k8s.io
```